An organization that has a customer-managed key should know that the Microsoft Purview label values in the Claude Compliance API activity feed are not encrypted with that key. Those values also have limited evidential weight: they are read from text in the file that carries no signature, which makes them suitable for triggering alerts but unable to prove a file's classification. Both cautions concern the `purview_sensitivity_labels` field on `claude_file_uploaded` activities.